While debugging a shopping assistant built on the Claude API, a QA analyst scrolls through a list of browser actions. For each one he wants to tell whether the model asked for it itself or whether something else made the request for the model.

The beta Messages reference of the Claude API gives browser toolset tool use blocks a field for this question, named `caller`, of type `BetaToolUseCaller`. It records which party invoked the tool call, and there are two possibilities: the model directly, or a server tool acting on the model's behalf. The field appears on blocks such as `BetaBrowserFindToolUseBlock`, `BetaBrowserFormInputToolUseBlock`, `BetaBrowserGetPageTextToolUseBlock` and `BetaBrowserFileUploadToolUseBlock`.

Because `caller` is optional, a block may come without it. The analyst's debugging script should read it when present and should not fail when it is absent.